Mei, a graduate student in economics, has an Anthropic API key and a terminal. Before writing any application code, she wants to set up a place for an agent to run Python by sending one request by hand.

The Claude API's beta Create Environment endpoint does this. She sends a POST to `https://api.anthropic.com/v1/environments` with four headers: the content type, the API version, the beta version and her key as a bearer token.

```bash
curl https://api.anthropic.com/v1/environments \
    -H 'Content-Type: application/json' \
    -H 'anthropic-version: 2026-10-21' \
    -H 'anthropic-beta: managed-agents-2026-04-01' \
    -H "Authorization: Bearer $ANTHROPIC_API_KEY" \
    -d '{
          "name": "python-data-analysis",
          "config": {
            "type": "cloud",
            "networking": {
              "type": "limited",
              "allow_package_managers": true,
              "allowed_hosts": ["api.example.com"]
            },
            "packages": {"pip": ["pandas", "numpy"]}
          },
          "description": "Python environment with data-analysis packages."
        }'
```

The key comes from the shell variable `ANTHROPIC_API_KEY` and travels in the `Authorization` header. A successful call returns HTTP 200 with the new environment object.